**Pull request feedback: an output-limit lookup for Claude models**

The submitted Python function:

```python
def output_cap(model_name: str) -> str:
    if model_name == "Claude Opus 4.6":
        return "300K"
    return "128K"
```

**Problem 1: the API is missing from the signature.** Claude Opus 4.6 has two ceilings. A synchronous Messages API call can produce at most 128K tokens. The 300K figure belongs to the Message Batches API alone.

**Problem 2: the higher limit is opt-in.** It is a beta capability, available only when the batch is sent with the `output-300k-2026-03-24` beta header.

**Problem 3: more models qualify.** Nine models support the header on the Message Batches API. A corrected version:

```python
BATCH_300K = {
    "Claude Opus 5.5", "Claude Opus 5", "Claude Opus 4.8",
    "Claude Opus 4.7", "Claude Opus 4.6",
    "Claude Sonnet 5.5", "Claude Sonnet 5", "Claude Sonnet 4.6",
    "Claude Haiku 5.5",
}

def allows_300k(model_name: str, is_batch: bool, betas: set) -> bool:
    return (
        is_batch
        and model_name in BATCH_300K
        and "output-300k-2026-03-24" in betas
    )
```

The set holds display names for readability. Claude Opus 5.6, Claude Sonnet 5.6 and Claude Fable 5.2 are not among the nine, so please don't add them on the assumption that newer models inherit the limit.

**Related note on cost.** Work that moves to batches for the longer output also gets the Batch API discount of 50% on both token directions. For Claude Opus 4.6, the $5 / MTok input price becomes $2.50 and the $25 / MTok output price becomes $12.50, where MTok means one million tokens. A full 300K-token batch response therefore costs $3.75 in output.